The "Constants & Quick Reference" list in `docx-js.md`, the tutorial of the docx skill in the resume-generator demo (anthropics/claude-agent-sdk-demos), names common constants of the `docx` JavaScript library. For underlines it gives `SINGLE`, `DOUBLE`, `WAVY` and `DASH`. For borders it gives `SINGLE`, `DOUBLE`, `DASHED` and `DOTTED`. For numbering it gives `DECIMAL` (1,2,3), `UPPER_ROMAN` (I,II,III) and `LOWER_LETTER` (a,b,c).